A translation agency's test suite asserts that any model usable for tuning response depth in direct requests is usable the same way in agents, and the reverse. The developer wonders whether that assumption is sound on each cloud the agency uses.

The control under test is the effort parameter, which sets how many tokens Claude spends. It is `output_config.effort` in the Messages API and `effort` on the agent's model object, or in a session's model override, in Managed Agents.

The assertion holds on two platforms. Claude Platform on AWS lists the same 15 models for both APIs, and Claude Models on Google Cloud (Anthropic managed) lists the same 18. Amazon Bedrock is the only cloud platform where the lists differ: 11 models for the Messages API and 17 for Managed Agents. Claude Opus 5.6 appears there only for Managed Agents, and Claude Mythos 5 only for the Messages API.